**pyserial and esptool in m5-onboard: two dependencies, two treatments**

The m5-onboard skill in the cwc-makers plugin provisions M5Stack ESP32 devices with two Python packages: pyserial, used for port enumeration and REPL I/O, and esptool, used for flashing. One is vendored (copied into the repository) and the other is deliberately kept out.

| | pyserial | esptool |
|---|---|---|
| License | BSD-3-Clause | GPLv2+ |
| Location | `onboard/scripts/vendor/` | User's pip-managed environment |
| Version or declaration | Pinned at 3.5 | Declared in `requirements.txt` |
| How it is found | `vendor_path.ensure_on_syspath()` | `importlib.util.find_spec("esptool")` |

Licensing explains the split. Leaving the GPL package to pip keeps the repository cleanly Apache-2.0, while pyserial's license is Apache-compatible.

The vendored pyserial is about 500 KB of pure Python, identical on macOS, Linux and Windows. Each script that imports `serial` first prepends the vendor directory to `sys.path`, so the bundled copy resolves whatever is installed system-wide, and a fresh clone needs no pip step for serial work.

esptool runs as a subprocess:

```python
[sys.executable, "-m", "esptool", ...]
```

A backstop search for its binary covers `~/Library/Python/*/bin/` on macOS, `~/.local/bin/` on Linux and `%APPDATA%\Python\Python3XX\Scripts\` on Windows.

The two packages meet in the preflight check that `onboard.py` runs at startup. If esptool is missing, or if pyserial is missing because `scripts/vendor/` was pruned, the script lists what is needed and asks whether to install it. Answering `Y` or pressing Enter runs the following command and then verifies the result:

```
python -m pip install --user <missing>
```

Inside a venv the `--user` flag is dropped. Non-interactive callers, such as piped stdin or CI, receive a manual-install hint and no prompt.